The mentor of a school robotics team flattens every path before sharing code with an agent, renaming `src/main.py` to `src_main.py` because he assumes all attachments share one folder. The agent's feedback then cites names that the students do not recognize.

Flattening is unnecessary in Claude Managed Agents (beta). The `mount_path` of a file resource, which sets where an uploaded file appears in the session's sandbox, may contain subdirectories. These Python entries go in the `resources` array when the session is created:

```python
resources = [
    {"type": "file", "file_id": "file_def456", "mount_path": "/config.json"},
    {"type": "file", "file_id": "file_ghi789", "mount_path": "/src/main.py"},
]
```

The second file shows up at `/mnt/session/uploads/src/main.py`. The `src` directory did not exist beforehand, and the platform creates it as part of mounting. Each session supports at most 500 files.